`client.Beta.Organization.ClaudeTag.SlackChannels.Delete` deletes a ClaudeTag Slack channel resource identified by `id`. It is a beta method of the Anthropic Go SDK, and its third argument is a params struct named `body`. The method sends DELETE /v1/organizations/claude_tag/slack_channels/{id} and returns `*anthropic.BetaClaudeTagDeletedSlackChannel` together with an error value.

```go
client.Beta.Organization.ClaudeTag.SlackChannels.Delete(
	ctx context.Context,
	id string,
	body anthropic.BetaOrganizationClaudeTagSlackChannelDeleteParams,
) (*anthropic.BetaClaudeTagDeletedSlackChannel, error)
```